Suppose a Claude API request begins with a long prefix that has been cached, and you want to know how much of the context window is left for the rest of the conversation. Every token in that prefix must be subtracted, just as it would be for uncached input. The price of those tokens is what differs, and that pricing effect comes from prompt caching, which frees no space in the context window.